**Q: What should our intake form ask so we catch EFS customers who don't fit the normal onboarding path?**

Ask five questions. Standard onboarding for Enterprise Frontier Safeguards (EFS, in beta) on Claude Models on Google Cloud (Google managed) assumes a new end customer who uses your product and your bucket. It changes when the answer to any of these is yes:

- **Do they already have a user profile?** Mark it as eligible instead of creating one.
- **Do they buy API access from you?** Create the profile with `access_type` set to `passthrough`.
- **Do they serve Claude to their own customers?** Follow the customer eligibility rules.
- **Do they need their own bucket?** Follow the rules for customer-held keys and buckets, after asking your Anthropic account team.
- **Are the people using your product unable to prompt the model?** Follow the rules for those products.